**Our backend passes a custom tool list at session start instead of using the agent's own. Does that list pick up the agent's approval requirement?**

It doesn't. With Claude Managed Agents on Amazon Bedrock, which is in beta, a session that overrides the agent's tools replaces them rather than layering on top. An `always_ask` permission policy saved on the agent's toolsets is therefore not enough for that session.

Repeat the requirement inside the override. Set `{"type": "always_ask"}` on the toolset's `default_config.permission_policy` (Java, PHP: `defaultConfig.permissionPolicy`; C#, Go: `DefaultConfig.PermissionPolicy`), and set it again on each `configs` entry (C#, Go: `Configs`) in the override that names some other policy. Those per-tool entries take precedence over the toolset's default, which is why both places need the value.